**Splitting plugin usage by surface**

Only three surfaces attribute activity to plugins: Cowork, Claude Code, and Chat and Cowork unified (Cowork's features inside claude.ai chat). A breakdown of plugin usage by surface therefore shows `cowork`, `claude_code` or `chat_cowork_unified` and nothing else. To get the breakdown from the Claude API's beta Get Plugin Usage endpoint, `GET /v1/organizations/analytics/plugins`, add `group_by[]=product` to the request. Without that grouping, rows omit the field that carries the surface, which is named `product`.